**New to Linked billing. Is a "spend cap" the same as the "monthly spend limit" on the approval page, and whose actions do its rules cover?**

They're two names for one setting. The spend cap is the ceiling on what your app can bill a given customer each month, and the approval page, where a person links their organization to your app, labels it a monthly spend limit. The cap rules cover the person who links as well as the customer's Admin and Billing members in the Claude Console. Those rules depend on the app's status: a cap of $50 USD or less is required until the app is live, and it's optional after that. Linked billing is part of the Claude Platform OAuth beta.